A paralegal often receives scanned documents turned sideways and asks Claude for help fixing them. His colleague, who is building a reusable package for the office, wonders whether this chore deserves its own saved code.

Anthropic's skill-creator skill, in the financial-services repository, uses nearly this case to show when a skill should bundle a script. A skill is a package that gives Claude specialized workflows and tools, and its `scripts/` folder holds executable code. The guide imagines a `pdf-editor` skill handling queries like "Help me rotate this PDF." Analyzing that query shows that rotating a PDF requires re-writing the same code each time, so the guide concludes that a script would be helpful to store in the skill:

```
scripts/rotate_pdf.py
```

The colleague can apply the same test to other chores: if the code would be rewritten on every request, store it as a script.